The example text in Section 7.3 of the clinical-trial-protocol skill's FDA clinical protocol template (anthropics/healthcare) is a guide to be customized as needed. It considers a participant lost to follow-up after failing to return for "<specify number of visits>" scheduled visits and being unable to be contacted by study site staff. When a required visit is missed, the site attempts to contact the participant, reschedule the visit within a time frame the protocol specifies, counsel the participant on the importance of maintaining the assigned visit schedule, and ascertain whether the participant wishes to and/or should continue in the study.